Anthropic's data team reported in June 2026 that its greatest gains in self-service analytics with Claude came from addressing each of three failure modes. It did so by collapsing ambiguity into a single governed answer, by making that answer easily discoverable, and by flagging when either has gone stale. The team presents this as holding whichever route a company takes to self-service analytics.